**I've been reading older MCP code and the enum handling looked fine to me. What was wrong with it that needed a whole proposal?**

SEP-1330, a Model Context Protocol (MCP) proposal created on 2025-08-11, named two problems with the `EnumSchema` of that time. One was how titles were attached to enumerated values: the schema relied on `enumNames`, which is a non-standard property. The other was that an enum allowed only one selection. That limit applied to elicitation, where the user is asked to supply input, and it would have carried over to any other schema object that adopted `EnumSchema` later. Since asking a user for several entries is common, the restriction mattered. The proposal is now a historical record, and the current MCP specification is authoritative.